`enableAutoLog` behavior fields are the example that the Smart Embed Event Contract gives of additional flags that can appear on Zoom Smart Embed events. The contract, a reference file in the phone skill of the partner-built Zoom plugin for Claude, also advises keeping a permissive parser for new optional fields, meaning a parser that tolerates fields it was not written to expect.